`handle_user_query` returns two values in the Claude Cookbook tutorial "How to build a RAG system using Claude and MongoDB" (March 6, 2024). The first, `response_text`, is the answer from `claude-opus-5-5`, built by joining the text blocks of the Claude API response. The second, `search_result`, is the string of article details compiled from the MongoDB vector search and sent to Claude as context. Because both come back, the calling Python code can print the answer next to the articles it was based on. The function ends with these lines:

```python
response_text = "".join(block.text for block in response.content if block.type == "text")
return response_text, search_result
```